**Should a bot merge every minor update unattended?**

The maintainer of a warehouse picking assistant wants dependency bumps to merge automatically unless the first version number changes. His code also imports a helper from `@anthropic-ai/sdk` that he found by reading the package rather than its documentation.

The Anthropic TypeScript SDK generally follows SemVer (semantic versioning) conventions, but three kinds of backward-incompatible change may be released as minor versions:

1. Changes that affect only static types, without breaking runtime behavior.
2. Changes to library internals that are technically public but not intended or documented for external use.
3. Changes that are not expected to impact the vast majority of users in practice.

His undocumented helper can fall under the second kind, and the first kind could surface at compile time. Running the type check and tests before merging, and dropping the internal import, addresses both.